**Q: I'm new to tool use with the Claude Messages API. When a tool call shows up, is there a way to tell whether the model made it itself or something else triggered it?**

There is. The Messages API has a type called `ToolUseCaller`, which records which party invoked the tool call: the model directly, or a server tool acting on the model's behalf. It has three variants:

- `DirectCaller` marks a tool invocation that came directly from the model.
- `ServerToolCaller` marks a tool invocation generated by a server-side tool.
- `ServerToolCaller20260120` is the third variant of the union.

You find this information in the `caller` field of a tool use block. On the generic `ToolUseBlock`, that field defaults to `{"type":"direct"}`.